When `clear_tool_uses_20250919` clears a tool result, it leaves a marker behind. The Claude API substitutes placeholder text that tells Claude the result was removed. The matching tool call, meaning the tool use parameters, stays where it is by default. Setting `clear_tool_inputs` to `true` changes that, so that calls and results are both cleared. This strategy, known as tool result clearing, is part of context editing, which is in beta.